**Work left to the developer after copying an upload sample**

Checking that a user has permission, that the quota allows the file, and that its type and size are acceptable is code that a Claude connector's developer writes. So is handling a file whose `size` is 0, and so are the server's remaining tools. None of this appears in Anthropic's SDK samples for MCP file uploads, in TypeScript or Python. Those samples are limited to advertising the experimental `io.modelcontextprotocol/files` extension, requiring sign-in, reading a call's declarations, and answering an upload's first call.